**Can I check the Skill ID against a fixed pattern before deleting?**

*We wrap the Claude API in an internal client, and I was going to reject any skill ID that doesn't match the prefix and length we see today before calling Delete Skill. Is that safe?*

No, don't hard-code that check. The Delete Skill endpoint of the Claude API, `DELETE /v1/skills/{skill_id}`, has a single path parameter, `skill_id`. It is a string that uniquely identifies the skill, and the format and length of skill IDs may change over time. An ID can look like `skill_01JAbcdefghijklmnopqrstuvw`, but a validator tied to that shape could start rejecting valid IDs later. Treat the value as a plain string and place it in the path as it is.